On Monday morning, a data engineer opens Claude Code in her terminal and is asked to sign in again. She files a help desk ticket, puzzled, because she never switched to Claude Enterprise and still uses Claude Desktop with the company's cloud provider.

The cause is a change that IT made while migrating Claude Desktop to Claude Enterprise. IT removed `forceLoginMethod` and `forceLoginGatewayUrl` from Claude Code's managed settings. Once both keys are gone, Claude Code in a terminal stops using the Claude apps gateway and prompts for a new sign-in. That applies to people who stay on the cloud provider too.

An administrator planning this removal should expect those prompts. With the keys removed, terminal Claude Code also accepts sign-ins from Anthropic accounts outside the organization, unless login is restricted to the organization.